# Wispr Flow Tools for Claude, Compared by Group

Wispr Flow's integration in the Claude marketplace gives Claude access to a user's meetings, notes and tasks through 16 tools. A tool here is a named operation that the integration exposes to Claude. Sorted by subject, the names fall into five groups of different sizes.

**Meetings (six tools).** This is the largest group: `get_meeting`, `get_meeting_by_calendar_id`, `get_upcoming_meeting`, `list_meeting_series`, `list_upcoming_meetings` and `search_meetings`. It is the only group that has names beginning with `list`.

**Tasks (four tools).** These are `add_task`, `get_task`, `search_tasks` and `update_task`. No other group has names beginning with `add` or `update`.

**Calendar (three tools).** The calendar group holds `get_calendar_event`, `search_calendar_events` and `resolve_calendar_link`. The last of these is the single tool whose name starts with `resolve`.

**Scratchpad notes (two tools).** Notes are covered by `get_scratchpad_note` and `search_scratchpad_notes`.

**Account information (one tool).** `get_account_info` stands alone.

The group sizes of six, four, three, two and one add up to the total of 16. A pattern in the naming runs across the four content groups: meetings, tasks, calendar events and scratchpad notes each have one tool whose name begins with `search` and at least one whose name begins with `get`. The account group has a `get` tool and no `search` tool.